**A `404` on a day-old Snowflake query result**

Twenty-four hours is how long the Snowflake SQL API v2 keeps the results of a statement. A client that asks for them later with `GET /api/v2/statements/{handle}` receives `404`, and the data can be obtained again only by executing the SQL a second time. The snowflake-api skill in Anthropic's claude-tag-plugins repository calls this limit the statement handle lifetime.